**Since `marketplace_app:master` says "view and manage", I take it I can delete and update sub account apps with it as well?**

The API list doesn't support that reading. `marketplace_app:master` is a Zoom classic OAuth scope described as "View and manage sub accounts' marketplace app info", but the Zoom plugin's classic-scopes reference in the anthropics/knowledge-work-plugins repository associates it with just one API, Create apps. Deleting an app and updating an app by manifest are not listed under it. Those two APIs appear under `marketplace_app:write` and `marketplace_app:write:admin`, which also include Create apps.